`model-update` is a slash command in the equity-research vertical plugin of Anthropic's GitHub repository anthropics/financial-services. It is defined in the file `plugins/vertical-plugins/equity-research/commands/model-update.md`, whose front matter gives its description as "Update a financial model with new data" and shows that it takes a company ticker as its argument. In this repository, vertical plugins bundle skills, slash commands and data connectors by financial-services vertical.

```
---
description: Update a financial model with new data
argument-hint: "[company ticker]"
---
```